A cloud environment's environment variables can hold `CLAUDE_CODE_ENABLE_TELEMETRY` and the `OTEL_*` variables for Claude Code cloud sessions in Anthropic-hosted environments. Set there, they configure OpenTelemetry export only for sessions that run in that one environment, and they are the route that reaches Claude Tag sessions. These variables are readable by anyone who uses the environment, so a credential doesn't belong among them. A collector token in `OTEL_EXPORTER_OTLP_HEADERS` is an example of what to keep out.